**Is this plugin's org-wide value its own or borrowed?**

*A plugin object from the Claude Enterprise Plugins API shows `organization_installation_preference` as `available`. How do I tell where that came from?*

Read the companion flag. `organization_installation_preference_inherited: true` means the value currently comes from the default of the plugin's marketplace.

The organization-wide value is resolved in a fixed order. The plugin's own organization-wide installation setting is used if it has one; failing that, the marketplace's default; failing that, `not_available`, which hides the plugin.

You control the link to the default. Setting an organization-wide value on the plugin ends the inheritance, and removing that setting with `DELETE /v1/organizations/plugins/{plugin_id}/installation_settings/{target}` returns the plugin to its marketplace's default. Installation settings apply to organization-owned plugins, and groups with their own setting get that setting instead.